Half of Priya's week as a security analyst goes to reading alerts that turn out to be nothing. Before she agrees to try another scanning tool, she asks what stops it from adding to the pile.

In Claude Security, Anthropic's code-scanning product powered by Claude Mythos 5.1, each finding is tested before anyone sees it. Every finding goes through what Anthropic calls an adversarial verification pass: Claude challenges its own results before surfacing them. The check applies to all findings, not to a selected few.

Anthropic says the pass has two effects. More real issues get reported, and fewer false positives, which are reports of a vulnerability that is not actually there, waste analyst time. The claim is fewer false positives rather than none, so Priya would still read and judge the findings that reach her.